Running scripts, uploading files, and reading console or network activity are browser abilities that Claude doesn't get by default from the Claude API's browser use tool. Switching one on makes sense when the job calls for it and the application's executor actually implements it; otherwise it stays off. Script execution has the page's full privileges and belongs only in credential-free sessions. In `browser_toolset_20260801`, the members concerned are named `javascript_exec`, `file_upload`, `read_console` and `read_network`.